Two developers at a sheet-music publisher compare responses from the same Claude Platform call and find them structured differently. One uses a script from last year, the other wrote hers this week, and neither request failed.

The older script probably still sends a retired beta header. `files-api-2025-04-14` belonged to the Files API and `skills-2025-10-02` to the Skills API. Both APIs are now out of beta, so neither header is needed. Requests that continue to send them keep working, which is why nothing raised an error, but their responses arrive in the old beta shapes.

To bring the scripts in line, the developer removes those two values from the old script and checks any parsing code that was written against the beta shapes. One Files request still needs a header, though a different one: filtering `files.list` by `scope_id`, which lists a Claude Managed Agents session's files, requires `managed-agents-2026-04-01`.